**Bug report: the Claude sign-in button looks wrong in the navigation bar**

*Context.* A team added a "Log in with Claude" button to its site header. The button belongs to Claude Platform OAuth, a Beta Service that can change and might not suit production use. Three problems were filed.

*Problem 1: the button had no styling at all.* The team had pasted the button's `<style>` block into the page's `<head>`, which is its normal place. The site's Content Security Policy, however, did not allow inline styles. In that case the block's rules belong in the site's style sheet, and the team moved them there.

*Problem 2: the words appeared in blue.* The header had its own rule for links, and it overrode the button's text color:

```css
.nav a { color: blue; }
```

Rules like this one must skip elements with the `claude-button` class:

```css
.nav a:not(.claude-button) { color: blue; }
```

One reviewer proposed keeping the blue so that the button matched the other links. That is not permitted. The colors, the font and the logo's size relative to the words stay as specified. A developer may change only the button's size and pick between the light and dark versions.

*Problem 3: the attempt to enlarge the button edited the wrong line.* A developer had changed the size inside the `font` line. The team restored it to `0.875rem` and edited the separate `font-size` line, which is the only line to change when resizing:

```css
font-size: 1rem; /* default: 0.875rem */
```

The scalable sizes then follow, because each is written as `calc(Nem / 14)`, with N being its pixel size at 14-pixel text.